The contract redlining workflow of Anthropic's legal team, described in December 2025, has Claude compare document versions in tools like Google Docs and Office 365, highlight the changes and recommend language from the commercial playbook. Team members also figured out how to have Claude work inside Google Docs, where it comments with suggested edits in real time. A reviewer can ask a question directly in the document and get immediate feedback. Mark Pike, Associate General Counsel, said that "it saves us hours of manual comparison."